**Q: How does the privacy triage skill in Anthropic's claude-for-legal repo know what our privacy policy promises?**

It reads them from the plugin's configuration file. The skill is `/privacy-legal:use-case-triage`, part of the privacy-legal plugin in the claude-for-legal GitHub repository, and it decides whether a data processing activity needs a privacy impact assessment (PIA) or can proceed. Step 4 of its workflow, the privacy policy conflict check, tells Claude to open this file:

```
~/.claude/plugins/config/claude-for-legal/privacy-legal/CLAUDE.md
```

Claude is to go to the section headed `## Privacy policy commitments` and compare the proposed activity against every commitment stated there. The instruction covers all of the listed commitments, so the check is meant to be complete rather than a sample of the ones that look most relevant.